# Tutorial: recording a PDF brief and a slide deck in an eval case

Suppose a Claude app reads a PDF brief and produces a PowerPoint deck plus a JSON outline. With the claude-api skill's eval format, three attachments make all of it visible in the full viewer. Paths below are relative to the flow root, `.claude/hillclimb/<flow>/`, and `baseline` is the variant directory.

**Step 1: attach the brief to the result row.** Inputs go in an `attachments` array on the case's `results.jsonl` row:

```json
"attachments": [{"kind":"pdf","ref":"baseline/inputs/case_12.pdf","alt":"source doc"}]
```

The full viewer places it above the first user turn and opens it in the browser's native PDF viewer.

**Step 2: save the outputs under the variant directory.** Write `baseline/out/case_12.pptx` and `baseline/out/case_12.json`.

**Step 3: reference them on the turn that produced them.** Outputs belong to the trace, not to the row:

```json
{"role":"assistant","content":"...","attachments":[
  {"kind":"json","ref":"baseline/out/case_12.json"},
  {"kind":"file","ref":"baseline/out/case_12.pptx"}
]}
```

Keep each `ref` relative to the flow root regardless of which report gets built. The lite report does not render attachments, so its users open these paths themselves.

**Step 4: know what to expect on screen.** In the full viewer the outline appears in a `<pre>` block, the same treatment that `text` attachments get. The deck has no inline preview: types such as pptx and docx use kind `file` and show as a download chip. Had the app produced an `image` or `svg`, it would display inline, and `html` would display in a sandboxed, scrollable iframe. Each attachment has a Hide/Show toggle.

**Step 5: allow for size.** Attachments under about 2 MB are inlined into `report.html`. A larger brief or deck remains a download link.